Birders submit sighting notes to a hobby app, and Claude flags the ones describing a species that is rare for the area. The developer has labeled her test notes as rare or ordinary. She knows she wants more than one score, yet she is unsure which measurement belongs to which group of notes.

In a confusion-matrix eval of a Claude app, the kind `/claude-api build-eval` sets up for classification, the labels split the work. Precision and recall are reported on the positives, here the rare sightings: recall shows how many rare notes were flagged, and precision shows how many flags were deserved. Specificity is reported on the negatives, the ordinary sightings, and shows how many were correctly left alone.

The false-positive rate and overall accuracy are reported as separate metrics alongside these. Her test set needs both labeled groups for this breakdown to work.